**Save and send** is the final button for changing a live Linked billing app's name, homepage, or redirect URIs (Claude Platform OAuth, beta); it saves the change and sends it to review. First edit the name or homepage on the **Appearance** tab, or redirect URIs on **Settings**, and click **Save changes**. A dialog box opens before anything is saved. If it displays **Prove your domain**, handle each named domain in turn: add its DNS TXT record, click **Check**, and at **Proven** click **Next domain** or **Continue**.